**Q: Theory's fine, but what can I concretely change this week in how I work with AI?**

Claude Academy's AI Capabilities and Limitations course offers four kinds of change to pick from in its closing exercise:

- a verification step
- a standing-context setup
- a checkpoint
- a habit of stating the goal and not just the format

The exercise doesn't ask you to adopt all four. You choose one task from your own work and one change, then write it down. For example, if you usually ask for "five bullet points," the fourth option would have you also say what those bullets are meant to accomplish.